Claude Academy's AI-native SDLC playbook recommends automating spec generation in three stages. At first the product owner runs the spec prompt by hand. Next the prompt is codified as an organization-level slash command. Finally, acceptance of intent.md (the request file) in the intent home becomes the trigger: a non-interactive job fires on the merge, runs the pass with the organization's skills loaded, and commits spec.md as a pull request. From then on, the product owner first gets involved at the review. The CI/CD play in Stage 5: Deploy covers the plumbing.